A consultant helping a client choose tools is writing a short summary of an add-on that lets Claude query Bitsight data. The client has asked two questions: does the vendor keep the answers that come back, and does it train AI on the traffic?

The Bitsight listing in the Claude marketplace addresses both for the Bitsight MCP server, the server that connects Claude to an organization's Bitsight data and the Bitsight API. It states: "Bitsight does not store API responses and does not use MCP traffic to train AI models."

The first half concerns the responses returned from API calls, and the second half concerns the traffic that passes through the MCP server. In her summary the consultant should present both points as statements from the Bitsight listing about what Bitsight does, and she can quote the sentence exactly.